**How many error codes a web fetch result can carry (Claude Messages API)**

Ten different error codes are defined for web fetch tool results in the Claude Messages API. Two of them concern the URL, namely `"url_too_long"` and `"url_not_allowed"`, and another is `"invalid_tool_input"`. Code that handles only these three leaves seven further values uncovered:

```
"invalid_tool_input"
"url_too_long"
"url_not_allowed"
```

All ten strings belong to the type named `WebFetchToolResultErrorCode`.